Claude's legal connectors and plugins were announced by Anthropic in a Claude changelog entry titled "Claude now connects to legal software with 20+ connectors and 12 plugins." The release has two parts. More than 20 new MCP connectors link Claude to the software that legal teams already rely on, and 12 practice-area plugins package the tasks lawyers run most. The entry is filed under the Plugins feature and the Legal department.